A saved session that used to be refused on resume, because the mode it ran in was turned off, now usually carries on in Claude Code 2.1.339. It switches to the ordinary tools, and the switch is permanent. The mode in question is Code Mode, and the same release let its sessions use `/fork`, `/background` and Remote Control.